**The tres-recon-gaps skill in the TRES Finance plugin**

The TRES Finance plugin is the official TRES Finance plugin for Claude Code, and it is kept in the GitHub repository anthropics/claude-plugins-community. It covers blockchain accounting workflows, ledger management and transaction analysis. One of its skills, tres-recon-gaps, handles reconciliation gaps, which are differences between the balance in the ledger and the balance on-chain. The skill queries these gaps, displays them and resolves them, and it requires the TRES Finance MCP connector.

Its trigger is narrow. The skill is meant to start only when a user explicitly asks to view or close reconciliation gaps, with requests such as "show me the reconciliation gaps" or "close the recon gaps". General balance queries, transaction history and ledger browsing are not meant to start it.

Once triggered, the skill follows a fixed order. Claude confirms the target date, optionally narrows the work to certain assets, fetches the gap data and enriches it with fiat values and on-chain balances. It then renders an HTML dashboard in which every gap row has two copy-prompt buttons, Plug and Auto-fill. The user pastes a copied prompt into the chat, Claude executes the action, and a data collect ends the workflow when the user is done.

The form of the output is also prescribed. The skill tells Claude always to produce a standalone `.html` file as the primary output and never to fall back to an inline widget. The visual spec is in `references/html-template-notes.md`, and Claude hands the finished file to the user with `present_files`.